**Where `claude_code` and `chat_cowork_unified` appear in project analytics**

The strings `claude_code` and `chat_cowork_unified` (Chat and Cowork unified) tell a Claude Enterprise organization which product a project's usage is billed under. They are the values of the `product` field in rows from Get Project Usage, the beta Claude API endpoint at `GET /v1/organizations/analytics/projects`, which requires the `read:analytics` scope. A client has two other cases to handle. A row may lack the field altogether because the product is unknown, and the set of values may grow beyond these two.